**Listed on the page, but not connected**

For a weekly status email, Rafael needs to say whether the AWS account behind his team's car-wash membership app is connected to Anthropic. The account shows up in the list, so he nearly writes "done", until he notices a failure label beside it.

That label is **Verification failed**, on the **Linked accounts** page of Claude Platform's Verification Portal. It means that the cloud account hasn't been linked yet, whatever its presence in the list suggests. Rafael should open the account from that page and click **Retry verification**.

His email should report the account as not linked. That also matches what his fellow admins see, because an attempt lives only in the browser that started it until verification succeeds.